**Q: I run the platform side for our team, so I care less about queries and more about admin chores. What can Claude's MongoDB Atlas plugin do with the Atlas setup itself?**

Infrastructure management is one of the key features named in the MongoDB Atlas plugin's Claude marketplace listing. The plugin can create clusters and upgrade them. It manages database users and IP access lists. It can also inspect cluster metadata, and that inspection reaches across your projects and organizations in Atlas. These administrative tasks sit alongside the plugin's data features, such as running queries and writing documents.